**Claude Code says "The search failed, so this is not a 'no matches' result". Does that mean my code isn't there?**

No, that message carries no information about whether your code exists. Claude Code's Grep and Glob tools search by running a program called ripgrep, and this tool error means the search failed before it returned a single result. Claude receives this text in place of results:

```text
The search failed, so this is not a "no matches" result: matches may exist. What happened to the search program (ripgrep) is not known, and no results were read. Run the search once more. If it fails again, tell the user that searches are failing.
```

On a first occurrence you can leave it alone. The message already instructs Claude to retry the search, and to report to you only if the second attempt fails too.